With full cluster access, the engineer behind a music school's lesson-scheduling assistant expects to cancel leftover credentials from his terminal after fixing a wrong tunnel ID.

Revocation for a Claude Enterprise MCP tunnel is done in claude.ai by an Owner, meaning an Owner or Primary Owner. That person opens tunnel pages from **Organization settings > Tunnels**, and the cleanup can touch two of them:

- On the correct tunnel's page, the Owner revokes the setup tokens obtained for it, under **Setup tokens**.
- On the wrong tunnel's page, if another tunnel was involved, the Owner revokes the tokens that this install and its added hosts used there, plus the certificate authority (CA) with this install's fingerprint.

Any token or CA that a wrong-tunnel install still uses is kept. Research preview tunnels use these instructions only on release 3.0.0 or later.